# Worked Example: From an MCP Resource Template to a Weather Forecast

A user planning a trip wants the Barcelona forecast for June 15, 2027. The AI application is connected to a weather server through the Model Context Protocol (MCP), version 2026-07-28.

**Finding the template.** The weather server exposes forecasts through a resource template, which is a URI with parameters, as opposed to a direct resource with a fixed URI. The application calls `resources/templates/list` and receives an array of template definitions, among them this one:

```json
{
  "uriTemplate": "weather://forecast/{city}/{date}",
  "name": "weather-forecast",
  "title": "Weather Forecast",
  "description": "Get weather forecast for any city and date",
  "mimeType": "application/json"
}
```

The `title`, `description` and `mimeType` fields are metadata that a template can include. They let the template document itself: they state what it returns and that the expected content is JSON.

**Filling in the parameters.** The method `completion/complete` suggests parameter values and returns them as an array. Servers that declare the `completions` capability can make these suggestions, so typing "Par" for `city` might bring back "Paris" or "Park City". This user enters Barcelona and the date, which produces `weather://forecast/Barcelona/2027-06-15`.

**Retrieving the contents.** The application sends `resources/read` with that URI as `params.uri`, along with a `_meta` object holding the protocol version and client capabilities. The method returns the resource data with metadata.

**Supplying the context.** The forecast reaches the model only as the application chooses to provide it. It could forward the raw JSON, or select just the relevant portion first. Here it gives the model the forecast together with the contents of `calendar://events/2027-06`, a direct resource holding June 2027 availability, so the model can check free dates and look up the weather.